Giving each business unit its own subagent looks like a way to keep teams from interfering with one another, since a shared agent lacks the strict module boundaries of a service and puts pricing's changes in the same context window as checkout's. Ali Shazal and Matthew Koen advise against that split on quality grounds. They favor a process covering ownership, per-change eval cases in CI, and the release calendar, described in Anthropic's September 2, 2026 article "A guide to the anatomy of effective commerce agents."